# What a Claude Code Plugin Is Made Of

Claude Code can be extended with skills, agents, hooks, and MCP servers. A plugin gathers such components into a single directory and adds a manifest, a file called `plugin.json` that gives the plugin its name. Claude Code treats the whole directory as one unit when loading it. That is why a plugin can be handed to other people, installed in more than one project, or published to a marketplace.

No particular component is mandatory. A plugin may contain one skill and nothing else, or it may combine skills with agents, hooks, and MCP servers in whatever mix its purpose calls for.

The plugin's own directory is known as the plugin root, and each kind of component has its place beneath it:

| Component | Location under the plugin root |
| :- | :- |
| Skills | `skills/` |
| Agents | `agents/` |
| Hooks | `hooks/hooks.json` |
| MCP server config | `.mcp.json` |

Packaging also affects names. Claude Code puts the plugin's name in front of every skill and agent that the plugin provides. A skill called `hello` inside a plugin called `my-plugin` is therefore run as:

```text
/my-plugin:hello
```

Because of this prefix, two different plugins can both ship a `hello` skill, and the two do not collide.

The folder is usable outside Claude Code as well. It installs on claude.ai and in Cowork without being rebuilt, but those products work with a different subset of the components. An author whose users are there should check which components are supported in each place.